**The Auto mode check test in Claude Desktop**

The Auto mode check test shows whether an LLM gateway passes the model provider's review of Claude's actions through. Note the time in UTC, then start a new Code session on the device itself, not on an SSH host. Select a model that supports Auto mode and set the permission mode to **Auto**. Ask for an action that Auto mode reviews, such as creating a file outside the project folder or fetching a web page. Select **Continue** if a card offers it, since the session may write its result only after you answer. Export the diagnostic report even if the action or turn fails.